`StringSchema` defines a text field in a Model Context Protocol (MCP) elicitation form, which a server requests through `elicitation/create` to collect non-sensitive information from the user via the client. Under the 2026-07-28 specification, `type: "string"` is its only required field. The optional fields are `title`, `description`, `minLength`, `maxLength`, `format` and `default`. This email input uses all of them:

```json
{
  "type": "string",
  "title": "Display Name",
  "description": "Description text",
  "minLength": 3,
  "maxLength": 50,
  "format": "email",
  "default": "user@example.com"
}
```